Slower agents and no error message, following an upgrade of self-hosted Claude Managed Agents from 0.16.0 or earlier, suggest checking the model and the provider. Is the agent on Claude Opus 4.8? Does it reach any model through Microsoft Foundry, Amazon Bedrock, or a `bedrock-invoke` model gateway? If it was also configured for faster speed, it has fallen back to standard speed, saving it is blocked, and so is overriding a session's model with that option. Update the agent so that it satisfies the requirements for fast mode.